**Tools change monthly, reference docs daily, chat constantly. One cache setting enough?**

*Long-time Messages API user, trying to decide how to cache a layered Claude prompt.*

This is the case that explicit cache breakpoints serve. You put `cache_control` directly on individual content blocks, which gives more control than automatic caching, where the system chooses the last cacheable block. A marked block looks like this:

```json
{
  "type": "text",
  "text": "You are a helpful assistant.",
  "cache_control": { "type": "ephemeral" }
}
```

Explicit breakpoints are useful when sections of a prompt change at different frequencies, or when you need fine-grained control over exactly what gets cached. A request has 4 breakpoint slots. You can also add the top-level field for the conversation, which takes one slot, on any platform but Amazon Bedrock (`bedrock-runtime`).